**`file_id` as protection against byte drift**

A `file_id` is a Files API reference used in Claude API requests for content whose bytes would otherwise change from turn to turn, such as a URL that is fetched again or an upload that is re-encoded. Such changes break preserved thinking on models like Claude Mythos 5.1 and Claude Haiku 5.5, where each `thinking` block is checked against the messages that came before it. The reference has no effect on how many tokens an image costs, so it cannot serve as a limit on image volume.